Previously hidden patterns and relationships in data were uncovered with Claude, under strict governance standards, by one company featured in Anthropic's Snowflake case study. Its CEO and Co-Founder, Jason Davis, credited access to Claude 3.5 models within Snowflake Cortex AI with unlocking value for shared clients more quickly, in a secure and governed way. The company is Simon Data, a provider of a composable customer data platform, or CDP.